**How one design step becomes a Kubernetes Job**

Running a single binder design step on Kubernetes follows a fixed sequence in a Claude Code session. A template is copied and given a name, a command and resources, and the copy is applied to the cluster. The session waits, using either `kubectl wait` or repeated calls to `kubectl get job`. Logs fetched by `kubectl logs` are stored in the working folder's `jobs/` directory, and the result is read. The template in Binder Gauntlet's Route B (anthropics/life-sciences) is the file `gpu-job.example.yaml`.